**`IMeetingAudioCtrlEvent` and the listener that implements it**

`IMeetingAudioCtrlEvent` is the Zoom Windows Meeting SDK's audio event listener interface. A C++ listener subclasses it and must implement every one of its pure virtual methods. The example `AudioEventListener` in the partner-built Zoom plugin's architecture guide shows four overrides and notes that other required methods must be implemented too:

```cpp
class AudioEventListener : public IMeetingAudioCtrlEvent {
public:
    void onUserAudioStatusChange(IList<IUserAudioStatus*>* lstAudioStatusChange) override;
    void onUserActiveAudioChange(IList<unsigned int>* plstActiveAudioUser) override;
    void onHostRequestStartAudio(IRequestStartAudioHandler* handler) override;
    void onMuteOnEntryStatusChange(bool bEnabled) override;
    // ... implement all other required methods
};
```